**Total beginner with Claude Managed Agents. In what order do I make the calls when porting an Agent SDK program in Python?**

There are four steps in the beta API: agent, environment, session, events.

```python
from anthropic import Anthropic

client = Anthropic()

agent = client.beta.agents.create(
    name="weather-agent",
    model="claude-opus-5-6",
    system="You are a concise weather assistant.",
)
environment = client.beta.environments.create(
    name="weather-env",
    config={
        "type": "cloud",
        "networking": {"type": "limited", "allow_package_managers": True},
    },
)
session = client.beta.sessions.create(
    agent={"type": "agent", "id": agent.id, "version": agent.version},
    environment_id=environment.id,
)
```

The session comes third because it refers to the agent's `id` and `version` and to the environment's `id`. For the fourth step, open `client.beta.sessions.events.stream(session.id)` to receive events and call `client.beta.sessions.events.send(...)` to send them. The first two steps happen only once, and later sessions reuse that same agent and environment.